A live trivia show turned on Claude's quicker response option for its on-air host assistant, leaving rehearsal tools at the normal pace. The producer asks the developer how the token use divides between the two.

Fast mode usage has its own dimension, `speed`, in the usage endpoint of the legacy Usage and Cost API. Grouping by it puts standard and fast usage side by side:

```bash
curl "https://api.anthropic.com/v1/organizations/usage_report/messages?\
starting_at=2026-02-01T00:00:00Z&\
ending_at=2026-02-08T00:00:00Z&\
group_by[]=speed&\
group_by[]=model&\
bucket_width=1d" \
  -H "anthropic-version: 2026-10-21" \
  -H "x-api-key: $ANTHROPIC_ADMIN_KEY"
```

To see only one side, the developer filters with `speeds[]`, whose valid values are `standard` and `fast`; `speeds[]=fast` keeps just the fast mode usage. The show's company needs a Claude Console organization and Admin API credentials. For anything newly built, the Usage and Cost Analytics API, in beta, is recommended.